The event and state handling check in the Zoom plugin's Meeting SDK Android runbook has three parts. Meeting or session state changes should be correlated with participant identity and role. Reconnect and waiting-room transitions should be handled explicitly. Callback, promise and event handlers should stay idempotent, meaning a repeated call has no extra effect, to avoid duplicate actions. The runbook ships in the partner-built Zoom plugin for Claude.